**What was so hard about producing the "State of Electronic Music" report before Audience Strategies used Claude?**

The work was manual. To produce this annual report on the UK's £2.4 billion electronic music sector, Audience Strategies had to process dozens of interviews and hundreds of thousands of words by hand. Founder David Boyle described the cost in Anthropic's case study: "Our past approach required hundreds of hours of work, making it hard to justify commercially despite the report's importance." He also pointed to a second problem that came after publication. "By the end of the report creation process, we lacked the energy for the crucial advocacy phase after publication, limiting its impact," Boyle said.